An elevator maintenance firm has two changes planned for its ticket-triage agent: move code execution onto company servers, and switch off file reading. The agent's triage playbooks come from `.claude/skills` in a mounted GitHub repository, and either change would cut them off.

In Claude Managed Agents, currently in beta, loading skills (reusable instruction folders) from a repository has two prerequisites. First, the session must run in a cloud sandbox, because self-hosted sandboxes don't support GitHub repository resources. Second, the `read` tool from the agent toolset must stay on, since discovery relies on it. That tool is enabled by default, so an untouched toolset already qualifies, but an agent with `read` disabled doesn't load repository skills.

To keep the playbooks arriving from GitHub, the firm leaves this agent in a cloud sandbox and leaves `read` enabled.